An attorney for a charter school is reviewing the K-12 terms for Claude for Teachers and flags the arbitration and indemnification clauses, which her state's law may not let a public entity accept. The US K-12 Public Sector Addendum deals with this. Public schools, districts, and charter schools accept it in addition to the K-12 terms when they set up a Claude for Teachers organization.

The addendum adjusts the terms to fit public entities. For example, the law of the school's state governs, and arbitration and indemnification will not apply where that state's law prohibits them.

Two limits matter for her review. The handling of student data stays the same with or without the addendum. It also has no bearing on individual teacher accounts, so staff who verified on their own are not covered by it.